Intuit QuickBooks in Claude, the plugin for working in QuickBooks from Claude, is available in the United States for all Claude plans on web and desktop. Some features depend on the user's QuickBooks plan. On Team and Enterprise plans, an Owner or Primary Owner must add both the plugin and the connector first. A user who can't find the plugin should confirm that they are in the United States and, on Team or Enterprise, that this step has been done.